Tomás is writing a cleanup script for a travel-itinerary agent. He has three IDs in his notes, for a store, a memory and one entry in that memory's history, and he is unsure which of them belong in the request that blanks out the entry.

The Claude API's beta Redact a Memory Version endpoint takes exactly two path parameters, both strings. `memory_store_id` is the ID of the memory store that holds the version, and it looks like `memstore_...`. `memory_version_id` is the ID of the version to redact, and it looks like `memver_...`. A memory version is one recorded change to a memory.

```
POST /v1/memory_stores/{memory_store_id}/memory_versions/{memory_version_id}/redact
```

The ID of the memory itself has no place in this path. Tomás can sort his notes by prefix: the `memstore_` value goes first and the `memver_` value second.